Ingrid runs an import pipeline over an unreliable network link, and she has seen files arrive cut short before. She needs to fetch a list file through the Claude API and be sure that her copy is complete before loading it.

The file is one version of an eligibility list in the beta User Profiles API. The Download Eligibility List endpoint serves it, and only platforms that Anthropic has approved for this can call it:

```
GET /v1/user_profiles/eligibility_lists/{eligibility_list_id}/content
```

Each version carries two values for checking a copy: `file.size_bytes` and `file.sha256`. After the download, Ingrid's pipeline measures the copy's length and compares it with `file.size_bytes`, then computes the copy's SHA-256 and compares it with `file.sha256`. If either one differs, the pipeline downloads the file again. The import step runs once both match.